**Questions and answers on judging a metric**

These answers come from the metrics-review skill in Anthropic's product-management plugin.

*What goes into a metric target?*
The skill names five inputs. The baseline is the current value, and it must be reliable before a target is set. The benchmark is what comparable products achieve. Trajectory is the current trend. Effort is the investment behind the goal, and bigger bets warrant more ambitious targets. Confidence is how sure the team is of hitting the number.

*Can a target above the current rate still be too low?*
It can. The skill's example is a metric already improving at 5% per month, for which a 6% target is not ambitious.

*Should a team set one target or two?*
The skill recommends two, a high-confidence "commit" and an ambitious "stretch".

*What should appear beside a number on a dashboard?*
A number without context is meaningless, in the skill's view. A dashboard should always show the current value together with trend direction and a comparison against a previous period, target or benchmark. All of its metrics should use the same time period, because mixing daily and monthly figures creates confusion.

*When are OKRs (Objectives and Key Results) checked?*
They are reviewed at mid-period, when effort allocation is adjusted if some Key Results are clearly off track, and graded at the end of the period.

*How is the final grade read?*
Grading should be honest. A score of 0.7-1.0 counts as achieved, 0.4-0.6 as progress and 0.0-0.3 as missed.